A research director named Helen has a spreadsheet of twelve people who should use a program that Anthropic issued to her company after approving its application. She planned to open each person's account in Claude and turn the program on one by one.

On Claude Enterprise plans, access follows a chain instead. The Anthropic-issued program, also called a grant, belongs to the organization. The grant is added to a custom role, and that role is assigned to groups of members, so the people in those groups receive it. Helen needs her twelve researchers in a group and an Owner or Primary Owner to handle the role under Organization settings > Roles. Groups are chosen on the role's Details tab and grants on its Models tab. Each researcher also needs the role type "Custom" on the Members page, since Owners and Admins with a built-in role aren't covered.